# Questions and answers: rate-limit entry IDs on Google Cloud (Anthropic managed)

**How do I list my organization's rate limits on Google Cloud (Anthropic managed)?**
Call List Organization Rate Limits, the beta organization API endpoint `GET /v1/organizations/rate_limits`, through your project's `claudeOrganization/invoke` path, with an access token from `gcloud`:

```bash
curl https://claude.googleapis.com/v1/projects/$ANTHROPIC_GOOGLE_CLOUD_PROJECT/locations/global/claudeOrganization/invoke/v1/organizations/rate_limits \
    -H 'anthropic-version: 2026-10-21' \
    -H "Authorization: Bearer $(gcloud auth application-default print-access-token)"
```

**What does the call return?**
It returns the organization's Messages API rate limits, with one entry for each rate-limit group. A group is a model family or an API-surface category such as the Message Batches API.

**Each entry shows two IDs. What is the difference?**
The top-level `id` identifies the rate-limit entry. The nested `group.id` is a separate identifier that belongs to the group.

**Which one goes into `rate_limit_id`?**
Use the entry's top-level `id`. Passing it as `rate_limit_id` is how you indicate the group when setting a workspace's rate-limit overrides.

**Will the entry `id` change between calls?**
It stays stable within the organization, so a value recorded for one organization can be used again there.

**Can I copy an entry `id` to a second organization?**
No. Entry IDs differ from one organization to another. List the second organization's rate limits and take the `id` from that response before setting overrides for its workspaces.